**How to Get Java LSP (Eclipse JDT.LS) Running with Claude Code**

Java LSP (Eclipse JDT.LS) is the Claude marketplace plugin, slug `jdtls-lsp`, that connects Claude Code to the Eclipse JDT Language Server for Java code intelligence. These steps follow the requirements and usage notes in its marketplace listing.

**Step 1: Check the project.** The plugin supports Java versions 1.8 through 24. It works with Maven projects, Gradle projects, and standalone Java project configurations.

**Step 2: Have a JDK in place.** The plugin requires Java 17+ in the form of a JDK (Java Development Kit). The listing states this requirement separately from the range of supported Java versions.

**Step 3: Install the `jdtls` binary.** On macOS, the binary is installed with Homebrew:

```
brew install jdtls
```

On Linux, it is installed through the system's package manager.

**Step 4: Install the plugin.** Its marketplace page is at `https://claude.com/marketplace/plugins/jdtls-lsp`.

**Step 5: Work on Java files.** Once the plugin is installed, the Java language server activates automatically when working with `.java` files. From that point, Claude Code draws on the language server for three kinds of work on Java projects: intelligent code suggestions, error diagnostics, and refactoring operations.